**Troubleshooting: unexpected member entries in the Claude Compliance API feed**

These entries concern activities returned by `GET /v1/compliance/activities`.

**A member reports being signed out everywhere.** Check for an `org_user_trusted_devices_revoked` activity whose `user_id` is that member's tagged ID. It records that an organization admin revoked the member's trusted devices and signed the member out of all active sessions. `devices_revoked_count` gives the number of trusted devices revoked, and `sessions_revoked_count` gives the number of active sessions ended.

**The revocation shows nonzero counts, yet `completed` is false.** The two values are consistent. A false `completed` marks an attempt that did revoke the counted credentials and then failed before finishing. The operation completed fully only when `completed` is true.

**The feed has activities about a member although nothing about them changed.** Reads are recorded as well as changes. `org_user_viewed` means an organization user was viewed, with that user's tagged ID in `user_id`. `org_users_listed` means the organization's users were listed, and it has no `user_id` field. To leave these out, name them in `exclude_activity_types[]`, or request only the wanted types with `activity_types[]`; the two parameters cannot be combined.

**An ID starting with `wapl_` appears and matches no user or invite.** It belongs to a warning appeal. When a member sends Anthropic a request to review a usage policy warning, the feed records `org_warning_appeal_submitted`, and `warning_appeal_id` holds the tagged ID of that request, for example "wapl_01HX...".